To stop repeated pings, a meal-kit support tool ignores any agent notification for a session that it has seen before. The repeats vanished, but so did the real second and third pauses in long conversations.

The filter keys on the session, while Claude Managed Agents webhooks (beta) should be deduplicated on the event. An endpoint can receive one event more than once. The top-level `event.id` is unique per event, not per delivery, and it equals the `webhook-id` header. An ID that arrives twice marks a retry, which can be discarded. In a Python Flask handler, after `unwrap()` returns `event`:

```python
if event.id in seen_event_ids:
    return "", 200
seen_event_ids.add(event.id)
```

`seen_event_ids` is the tool's own store. A new pause in the same session brings a new `event.id` and passes through.